Each role's `gates.py` and the state model in its `types.py` carry the write pattern of the `anthropics/commerce-agents` reference, where a role is the shopping agent or the merchant agent. Seen ids, caps and a lock are enforced in code, and a call that is held names the gate that held it. This stands in place of a design where a write takes any id and its caps appear only in prompt text. Rules 5–9 and 16 of the commerce-builder plugin's commerce-trust-safety skill cover the pattern.